# Design note: where Claude Code keeps output style definitions and selections

Output styles in Claude Code set Claude's role, tone, and response format for a session. Their configuration has two separate parts: the files that define custom styles, and the setting that records which style is selected.

## Definitions

A custom style file is saved at one of three levels.

| Level | Directory |
| :- | :- |
| User | `~/.claude/output-styles` |
| Project | `.claude/output-styles` |
| Managed policy | `.claude/output-styles` inside the managed settings directory |

Plugins are a further supply, since a plugin can include styles in its `output-styles/` directory.

## Selection

The active style is the value of the `outputStyle` field in a settings file. You can edit the field yourself or use an interactive route: the `/output-style` command, the terminal's `/config` menu, or the VS Code extension's menu. All three interactive routes write to `.claude/settings.local.json`, which is the local project level.

A default that follows you across projects goes in `~/.claude/settings.json`:

```json
{
  "outputStyle": "Concise"
}
```

Written by hand, the value has to match the capitalization of the style's name, as in `Concise`, `Proactive`, `Explanatory`, or `Learning`. The `/output-style` command, by contrast, ignores case.

## How the two selection levels interact

A project's own settings files outrank the value in `~/.claude/settings.json`. Suppose the user-level file holds `Concise` and you run `/output-style explanatory` in one repository. That choice is saved in the repository's `.claude/settings.local.json`, so the repository uses Explanatory while projects with no `outputStyle` setting of their own keep Concise.